**From every workspace down to one**

Three product teams at a furniture retailer now have separate workspaces, but the catalog importer's federation rule is still enabled in all of them. The developer wants it confined to the catalog workspace and intends to flip one flag today and name the workspace tomorrow.

The Anthropic Terraform provider needs both edits in the same apply. On the `anthropic_federation_rule`, set `applies_to_all_workspaces` to `false` and set the rule's own `workspace_id`:

```hcl
resource "anthropic_federation_rule" "importer" {
  # other arguments omitted
  applies_to_all_workspaces = false
  workspace_id              = "wrkspc_00000000000000000000000"
}
```

Afterwards the rule is enabled only in the workspaces on its `workspace_ids` list. That list can hold more than the workspace just set, so check it before assuming the importer is confined. `anthropic_federation_rule_workspace` resources each enable the rule in one more workspace, and someone outside Terraform may have added others.